**When `workflow_run.error` shows up for something outside the documented limits, what should my handler expect next?**

That depends on when the server found the problem. Claude Managed Agents (beta) has limits and rules for workflows (programs an agent writes to run many agents) beyond the listed ones. All three cases send `workflow_run.error`:

- **Over an unlisted limit when the agent starts the run:** the server refuses the start, and no run exists.
- **Over an unlisted limit later:** the run can then end with `unknown_error`.
- **A broken workflow rule other than a limit, found after the start:** the run can then end with `program_error`.

Your handler shouldn't assume that a run stands behind every such event. In the last two cases the run can end that way, but the ending isn't certain, so watch for `workflow_run.status_ended`.